# Recipes: all batches, fifty batches, or one page at a time in Java

The Anthropic Java SDK exposes batch processing on the Claude API under `client.messages().batches()`. Each recipe here starts from the same synchronous call on an `AnthropicClient` named `client`, which returns one page of results:

```java
import com.anthropic.models.messages.batches.BatchListPage;
import com.anthropic.models.messages.batches.MessageBatch;

BatchListPage page = client.messages().batches().list();
```

**Recipe 1: an export of everything.** Because the result of `autoPager()` is an Iterable, an enhanced `for` loop reaches every `MessageBatch`, whichever page holds it.

```java
for (MessageBatch batch : page.autoPager()) {
    IO.println(batch);
}
```

**Recipe 2: a capped preview.** Calling `.stream()` on the auto-pager yields a Java Stream, so standard operators apply. This pipeline processes no more than 50 batches.

```java
page.autoPager()
    .stream()
    .limit(50)
    .forEach(batch -> IO.println(batch));
```

**Recipe 3: work between pages.** When the program must act on a page as a unit, or choose the moment of the next request, it drives the loop itself. `items()` gives the current page's contents, `hasNextPage()` reports whether more remain, and `nextPage()` fetches them.

```java
while (true) {
    for (MessageBatch batch : page.items()) {
        IO.println(batch);
    }

    if (!page.hasNextPage()) {
        break;
    }

    page = page.nextPage();
}
```

The check comes after the inner loop so that the last page is processed before the exit. On JDKs older than 25, write `System.out.println` for `IO.println`; the SDK itself needs Java 8 or later.